**`anthropic_beta_deployment` after the API pauses it**

An `anthropic_beta_deployment` in the Anthropic Terraform provider exposes a read-only `status` and a `paused_reason`. When a run fails in a way that retrying won't fix, the API pauses the deployment, `status` shows `paused`, and `paused_reason` gives the cause. An environment or vault that was archived or deleted is an example of such a failure. Terraform doesn't resume the deployment. Read the reason, correct the underlying problem, and unpause the deployment yourself, in that order.